Starting with version 2.1.319, Claude Code can deny a tool call that would need the user's approval and keep the turn going. This behavior is supported in terminal sessions and `-p` runs, in the VS Code extension and local desktop sessions, and in subagents and agent teams. A user who wants it in any of these environments needs Claude Code 2.1.319 or later and the setting `permissions.denyInsteadOfPrompting` set to `true`.